Local code can call the Claude API with no API key exported: the Anthropic SDK and Anthropic's CLI both pick up signed-in credentials automatically, provided `ANTHROPIC_API_KEY` is not set. Getting those credentials takes a browser sign-in. The first one asks you to choose a workspace, preceded by an organization if you belong to several. The command that starts it is:

```bash
ant auth login
```